The algorithmic-art skill from Anthropic's anthropics/skills repository separates what stays constant in every artwork from what changes. Its three constants are Anthropic branding (colors, fonts, layout), seed navigation for moving between variations, and a self-contained HTML artifact. The algorithm, the parameters, the UI controls and the visual outcome are all variable. For the best results, the skill tells Claude to trust creativity and let the philosophy, its written description of the computational approach, guide the implementation.